**Q: Which data sources should Claude be hooked up to first for a finance pilot?**

Anthropic's Claude adoption roadmap for financial firms says the connector set usually starts with the Microsoft 365 connector, which gives access to Outlook, Teams, SharePoint and OneDrive. To that, firms add one or two market data, research or document providers that the pilot team uses. Examples given are FactSet, S&P Capital IQ, Morningstar, Moody's, Chronograph and Egnyte.

There are two ways to get them. A firm can install them a la carte as MCP (Model Context Protocol) connectors, or access them inside one of Anthropic's finance plugins. The plugin route does not remove the setup work: each connector still needs to be set up individually.